Michael Moore's "Seven security projects for defenders to start now," published by Anthropic on December 18, 2026, reminds security teams that logs themselves can be compromised or altered. It advises protecting observability infrastructure at least as strongly as an organization's most critical systems. It also calls for backup plans covering what happens if that infrastructure is compromised or becomes untrustworthy.